An office manager at a furniture wholesaler checks several supplier websites every week. He opens each one, clicks through to the product pages, notes the details and saves a picture of what he saw. He asks a colleague how an AI assistant could ever reach a browser to do these steps.

Kapture Browser Automation, a plugin in the Claude marketplace, is built for that gap. According to its listing, Kapture enables AI assistants like Claude to control web browsers through a Chrome DevTools extension. It acts as a bridge between MCP clients, meaning applications that speak the Model Context Protocol, and browser automation. Four kinds of work cross that bridge: navigating pages, interacting with elements, capturing screenshots and extracting information from websites. Those four match his weekly round of opening, clicking, noting and saving.